On an Enterprise plan, access to Claude in Slack can follow roles. The deciding factor is a capability named **Claude Tag in Slack**: members whose role grants it can use Claude, and members whose role lacks it are left out. This role check takes effect when an Owner enables a Claude Tag setting on the **Slack** page's **Advanced** tab. The setting's label is **Restrict to roles with Claude Tag access**.